**I thought chats in the Claude desktop app stayed on that computer. Do I have to start over when I switch to my phone?**

You don't. With Claude for Education, your conversations synchronize across all platforms: the web version at claude.ai, Claude for Desktop, and the iOS and Android mobile apps. You can begin a conversation on one device and continue it on another, for example starting a study guide on your laptop and picking it up on your phone later. On the mobile app, sign in with the same university account that you use on the web.